**The timeline of a life sciences AI pilot**

Step 2 of Anthropic's "Enterprise AI Transformation Guide for Life Sciences", titled "Launch a pilot", says good pilots bring quick wins while building capability. It asks organizations to pick projects with care, show potential across functions, and learn rigorously from each experiment. Its advice can be laid out in time.

**Before launch.** Concrete success metrics come first, and stakeholders should understand and accept them. The guide says they typically cover five dimensions: adoption, efficiency, quality, scientific and regulatory impact, and satisfaction.

**Every week.** The team tracks those metrics so that issues are caught early.

**Every month.** A review of the metrics reveals trends, and adjustments rest on data rather than assumptions. The guide says this rhythm builds accountability and confidence in the AI program. It also suggests a monthly AI showcase, a session where pilot teams present their work so that other functions can learn from it. A showcase should include live demonstrations in scientific or regulatory workflows, before-and-after comparisons of documentation time or analysis speed, and open discussion of the validation approaches and safety considerations found along the way.

**After the pilot concludes.** The team holds a post-mortem, a review of what happened and why. The guide advises looking beyond headline numbers to moments of unexpected value, friction that arose in practice, and workarounds that teams invented, since such anecdotes are often more informative than the metrics. Technical questions cover system reliability, integration snags, data-quality surprises, and infrastructure needs that surfaced only under real conditions. The review also asks why some teams embraced the tool while others quietly resisted it.